A tutor assembling worked solutions for his students asks when an automated solver is allowed to give up on a problem, since he does not want it quitting after one failed check.

Step 6d of the math-olympiad skill (anthropics/claude-plugins-official) answers this, and it is marked not optional. After any ABSTAIN at the verify stage, one deep-mode agent, a single focused solver with no time limit, is launched automatically before the abstention goes into the output. It is given four things:

- the problem statement;
- the best partial proof from the tight-budget solvers, the timed reasoning-only agents;
- the verifiers' descriptions of what specifically did not close;
- an instruction banning web access and allowing only bounded local computation through Bash/Python, with a 60-second limit.

Only if this deep agent also abstains is the abstention written.